An engineering director, Tomasz, has ten minutes before a planning meeting and wants to know what a colleague's audit write-up will tell him. The colleague ran Default Attack Surface Reduction, stage 1 of the attack-surface-analysis skill in the Claude Security plugin for Claude Code. The skill fixes the report's contents. It gives the pin, the reference from the starting instructions that every reachability claim is relative to, then the stage's scope and measurements in numbers. It lists confirmed candidates (reachable code that default functionality doesn't use) with their axis movement, such as pre-authentication to post-authentication. It lists the gates, the patches that restrict that code, each marked unverified because nothing of the target is built or run. Unproven, unresolved and refuted items are listed separately, so Tomasz can tell them apart from what was confirmed.